Priya's team builds a desktop assistant that pulls its list of installable MCP (Model Context Protocol) servers from the public catalog at `registry.modelcontextprotocol.io`. Her manager asks how often that catalog is meant to be reachable, and whether anyone would notice if it went down.

That catalog is the official MCP Registry, and the MCP Registry Working Group runs it, including uptime, monitoring and incident response. The group's charter lists a success criterion of at least 99.9% uptime, backed by automated monitoring and alerting. Priya can report 99.9% as the level the group measures itself against; the charter presents it as a goal for success, not as a measured result. The charter also lists uptime and monitoring automation as a Planned work item with a Q2 2026 target. Questions about it can go to the `#registry-dev` Discord channel.